**Decision guide: does MSApps Python LSP fit the task?**

MSApps Python LSP is a Claude marketplace plugin from MSApps. Three questions help in judging whether it matches a given need.

**1. Is the code written in Python?** The plugin is specific to that language. It supplies Claude with real-time Python code intelligence through the Pyright language server, a program that analyzes code and answers questions about it. The advertised features are type errors, go-to-definition, find references and hover.

**2. Does the work call for semantic information about the source?** The plugin contains a skill called `python-lsp`, which instructs Claude to use it whenever Claude needs semantic intelligence on Python source. The skill names five such needs, each of which corresponds to an everyday question:

- Type errors: where do the types in this file conflict?
- Import resolution: what does this import point to?
- Go-to-definition: where is this function defined?
- Find-references: where else is this name used?
- Hover type information: what type does this symbol have?

A task that raises any of these questions about Python code falls within the skill's stated scope. "Python LSP" is among the phrases that the skill lists as triggers.

**3. Does it matter who the developer is?** MSApps Python LSP carries the Verified developer tier. In the Claude marketplace, that tier marks plugins from developers whose identity Anthropic has verified.

Anyone looking for the plugin by category will find it listed under both Engineering and Code.